**No warning, no error, and no parameter**

A stock-photo agency captions its uploads in message batches with `claude-opus-5-6`. To try a setting that isn't public yet, a developer adds it to the call that looks up one batch. The code runs cleanly, yet the value never shows up in the outgoing request.

The Anthropic TypeScript SDK silently drops undocumented parameters in two cases: on `DELETE` requests, and on calls with no query or body parameters of their own. `client.messages.batches.retrieve()` belongs to the second group.

For such calls, send the value through the `query` or `body` request option, given as the last argument:

```typescript
await client.messages.batches.retrieve(id, {}, { query: { baz: "value" } });
```

Here `baz` stands in for the real parameter name. Both options replace: `query` overwrites the query parameters that a method sends, so include those too, and `body` overwrites the whole body.